# Pre-launch briefing: abuse protection for an authless hosted MCP server

This briefing is for reviewers of a hosted MCP server that will accept callers without a token. It draws on `abuse-protection.md`, a reference file shipped with the `build-mcp-app` skill in Anthropic's `mcp-server-dev` plugin (GitHub repository anthropics/claude-plugins-official).

**Upstream cost.** Check whether tools that wrap a third-party API cache their responses. The reference names an in-process LRU (least recently used) cache as the primary cost control, because repeated queries cost nothing and thundering-herd load is absorbed. The key should be the normalized query and should contain no secrets, and the TTL should be hours. Rate limits sit behind the cache as a safety net.

**Proxy trust.** Find the call `app.set('trust proxy', N)`, without which `req.ip` ignores `X-Forwarded-For`. The number must equal the trusted hops in the deployment, for example `1` for a single load balancer or `2` for Cloudflare in front of an origin load balancer. A value of `true` must never reach production. It trusts every hop, so a direct client could forge `X-Forwarded-For` and obtain the rate-limit tier meant for Anthropic's egress addresses.

**Use of Anthropic's IP ranges.** Confirm that the ranges select a rate-limit tier and do not gate access. Blocking all other addresses shuts out Claude Desktop, Claude Code and every other MCP host, so the reference reserves it for cases where claude.ai-only is an explicit goal.

**Per-user limits.** Ask whether the product truly needs them. If it does, the reference says that is the point at which to add OAuth.